**Carrying data and settings to a new Compose stack**

A new Docker Compose stack of self-hosted Claude Managed Agents needs the names of the existing database and volumes to locate its data. Leave the old stack up, change to the directory holding its `docker-compose.yml`, and run the following. Substitute the full path of the new archive's directory for `<directory>`, and its file name minus `.tar.gz` for `<archive>`.

```bash
releases="<directory>"
tar -xzf "$releases/<archive>.tar.gz" -C "$releases" &&
sh "$releases/<archive>/compose/keep-names.sh" && cp .env compose.config.yaml "$releases/<archive>/compose/"
```

The sequence extracts the archive, saves those names to `.env`, and copies your settings. The script that saves the names is `keep-names.sh`.